**Q: When Claude's output just won't match my schema, what does the failure look like, and is that turn part of my message thread afterwards?**

Output that never matches its schema surfaces in one of two ways: the response ends with `stop_reason: "schema_enforcement_failed"`, or, on a stream, you receive an `error` event.

Whether the turn exists on the server is uncertain. On a Messages API message thread (beta, header `message-threads-2026-08-12`), the API might not store such a response. The SDK's thread helper, however, can keep it, so finding the response on the helper's side doesn't show that the API stored it. In a loop you wrote yourself with a schema or strict tools, leave the response out of your history and start a new thread without it.